Suppose you have asked Anthropic to review your connector so that Claude can offer **Continue with Claude** to the people who add it. While that request is still open, you change the OAuth app that your live server uses, and the change puts the app into review. Your connector request is now canceled. This is how sign-up from your connector, which is in beta, treats an open connector review request once an app change starts an app review.